**`include_partial_messages` and `includePartialMessages`**

`include_partial_messages` (Python) and `includePartialMessages` (TypeScript) are the Claude Agent SDK options that switch on streaming output. Set to true, the option makes the SDK yield `StreamEvent` messages, which hold raw API events as they arrive. These come in addition to the usual `AssistantMessage` and `ResultMessage`, which continue to be delivered.

Python:

```python
options = ClaudeAgentOptions(include_partial_messages=True)
```

TypeScript:

```typescript
query({
  prompt: "List the files in my project",
  options: { includePartialMessages: true }
})
```